**Financial data for Claude in Excel, PowerPoint, Word, and Outlook**

An analyst who wants Claude to draw on financial data from outside the current workbook or deck can use a connector, the Claude for M365 feature that links external tools. When signed in directly with a Claude account, the common choices for financial data are S&P Global, LSEG, and Daloopa. An organization may also have enabled custom connectors of its own, which can carry security risks. Users on a third-party platform such as Amazon Bedrock instead get the MCP servers configured by their admin.